A university lecturer connected her transcription account to Claude last term to caption her recorded lectures. The term is over, and she wants to see whether the connection is still being used and perhaps shut it off. Scriptivox keeps this in one place: her Scriptivox Connected apps page, which lists every app connected to her account. There she can see when each app was last used, which answers her first question. She then has two controls. She can switch AI access off, or she can disconnect the app. Both options are on that same page, alongside any other apps she has linked to Scriptivox.